"Closing the loop", a Stage 6 play in Anthropic's AI-native SDLC playbook, can be triggered by a scheduled workflow in GitHub or GitLab, a webhook from the existing monitoring stack, or a cron job inside the network. Claude runs stateless, either as a non-interactive step on a CI runner or as an Agent SDK service in a sandboxed container. The prerequisites are intent.md (the structured output that restarts the loop), Claude-accelerated PR reviews, hooks as an action boundary, and a CI/CD rollback path. The detection script needs a metrics store to query, such as Prometheus or the CI system's API, and repository read access is required.